**Code review: beta headers for memory store calls on the Claude API**

A pull request adds a raw HTTP client for Claude Managed Agents. It attaches the same value to every call, including those to `/v1/memory_stores`:

```http
anthropic-beta: managed-agents-2026-04-01,agent-memory-2026-07-22
```

**Reviewer's comment.** The comma syntax is fine, but this pair cannot be combined on memory store endpoints. There, `agent-memory-2026-07-22` takes the place of `managed-agents-2026-04-01`, and a request that carries both gets a `400` error.

These values are endpoint-specific beta headers: some beta APIs are tied to particular endpoints and need their own beta name on every request. Choose the value by path:

- `/v1/agents`, `/v1/sessions` and `/v1/environments` need `managed-agents-2026-04-01`.
- `/v1/memory_stores` and its sub-resources need `agent-memory-2026-07-22`.
- `/v1/tunnels`, the MCP tunnels API, needs `mcp-tunnels-2026-06-22`.

The memory store calls should therefore send:

```http
anthropic-beta: agent-memory-2026-07-22
```

**Alternative.** Writing these headers by hand is only necessary for raw HTTP. The client SDK's beta namespace (`client.beta`, or `client.Beta` in C# and Go, `client.beta()` in Java and Rust, `$client->beta` in PHP) attaches the right one for each endpoint, which would remove this mapping from our code.

**Portability note.** The mapping above is for the Claude API. If this client later targets Claude Managed Agents for Amazon Bedrock, memory store endpoints on that platform take `managed-agents-2026-04-01` in place of `agent-memory-2026-07-22`.